**Q: I keep opening a second terminal to see what Claude Code has changed in my files while it works. Is there something built in for that?**

Yes. Claude Code 2.1.260, released September 3, 2026, added a diff panel. It opens beside the conversation and shows your uncommitted changes as Claude edits, so you can follow the edits without leaving the session. Toggle it with a slash command:

```
/diff
```

Because `/diff` is a toggle, the same command opens and closes the panel. The release described the panel as opening in fullscreen mode, so use that mode for the side-by-side view. To confirm that your installation is 2.1.260 or later, run `claude --version`.